**`/code-review` and `/code-review ultra`: two stages of review**

`/code-review` and `/code-review ultra` are both Claude Code commands that examine code, but each fits a different point in a workflow. The plain `/code-review` is best for quick feedback while you iterate. `/code-review ultra` starts ultrareview, a research preview multi-agent review in the cloud, and is best for pre-merge confidence on substantial changes. Ultrareview requires signing in with a claude.ai account; if you can't run it, `/code-review` reviews your changes locally.